**`"oversized_image": "error"` on a Claude API image block**

`"oversized_image": "error"` is set through the `transformations` field of an `image` content block in the Claude API.

```json
"oversized_image": "error"
```

It causes an image that exceeds the model's resolution limits to be rejected with an error instead of resized. Without it, Claude models such as Claude Opus 5.6 might resize an image that is too large, which can make text less legible. Rejection is important for coordinate workflows, where Claude returns pixel positions. Developers can also pre-resize images, crop them, or do both before sending.